Four tool names in one Claude marketplace listing contain the word "graph": `get_graph_schema`, `run_graph_query`, `search_graph_values` and `search_graph_fields`. The other four are `get_organization_details`, `get_query_examples`, `find_user_quote` and `resolve_taxonomy_scope`. Together these eight tools make up the Enterpret integration, which lets users analyze customer feedback and voice of customer data in Claude.